Volunteers for a youth soccer league email match results on weekends, and someone has to type them into the regional association's web form. The developer's workaround on Claude Opus 4.6 has the model extract the scores while a hand-written script fills in the fields, and the script breaks whenever the form's layout changes.

All of the remaining work happens inside a webpage, which is what the browser use tool on Claude Platform is for. Claude Opus 5.6 supports it, and applications migrating from Claude Opus 4.7, 4.6, 4.5 or 4.1 gain that support with the move.

The developer switches the model ID to `claude-opus-5-6` and gives the agent the browser use tool for the form-filling step. The ID change alone can cause 400 errors: coming from Claude Opus 4.6, thinking budgets and sampling parameters are rejected, so they have to be removed.